Sofia's warehouse agent has a tool that prints shipping labels. After a turn was cut short and continued, a label printed that she never saw requested in the message her loop received, even though her code had left the loop with `break`.

On a message thread (beta) in the Anthropic TypeScript SDK, a tool runner that resumes a turn also runs the turn's earlier tool calls. Those calls are not in the message it yields, and they run even after a `break`. The exception is calls that were in the `deferredToolCalls` of an earlier runner on the same thread, as they are with `runToolsEagerly`.

To choose which calls run, Sofia finishes the turn with `thread.send()` instead of `thread.toolRunner()`. She then finds the turn's calls in `thread.messages` and answers them herself.